A technical writer has a helper in Claude Code that checks documentation against the code. He wants it to look things up and nothing more, and so far his only safeguard is a sentence in its prompt. The helper is a custom subagent, a specialized assistant defined in a file, and its `tools` frontmatter field lists the tools it can use.

```yaml
---
name: docs-checker
description: Checks documentation against the code
tools: Read, Glob, Grep
---
```

The value can be a comma-separated string, as above, or a YAML list. Leaving the field out does not mean no tools: the subagent then inherits every tool available to subagents. Spelling matters too. If no entry in the list resolves to a real tool, the subagent usually fails to launch, and the error names the entries.